**Q: My Jupyter cell has shown `[*]` for a minute while Claude builds an Excel file. It's hung, so I should restart it, right?**

Leave it running, since that wait is normal. The `[*]` marker means the cell is still executing. According to the Claude Cookbook tutorial "Introduction to Claude Skills" (October 14, 2025), generating an Excel file with charts and formatting through the Anthropic-managed `xlsx` skill (beta, called from the Python SDK) typically takes 1-2 minutes, because Claude has to run code and create the file. Do not interrupt the cell; let it complete fully. Very complex documents may take longer, so the tutorial recommends verifying your setup with a minimal example and adding features incrementally.